A video editor has a storyboard with a 6-second gap and wants to fill it with an animated version of a still photo. She plans to request exactly six seconds from Sora 2 through QuickDesign.

That length is unavailable. The QuickDesign skill in anthropics/claude-plugins-community states that Sora 2 Image-to-Video (`sora2-i2v`) works on a discrete duration grid of `4`, `8` and `12` seconds only. It rules out values like 5, 6 and 9 seconds by name and says to plan accordingly.

The editor therefore has to build the shot around one of the three lengths, and the nearest to her gap are 4 and 8 seconds. She can check the live cost of the 8-second option first:

```bash
quickdesign cost sora2-i2v -d 8
```